To improve its process from one month-end close to the next, a finance team looks back after every close at five things. It identifies what went well and should continue, what ran longer than expected and the reason, and which blockers came up and how to prevent them. It also considers whether any surprises in the financial results should have been caught earlier, and what could be automated or streamlined for the following month. These are the close retrospective questions in the close-management skill of Anthropic's finance plugin.